**Q: If I message Zapia about something I want to buy, my understanding is that it only suggests products and leaves the actual buying to me somewhere else. Right?**

Not quite, because Zapia covers both steps. In BrainLogic's AI assistant, users ask natural language questions about products they're interested in. Claude then analyzes the query, accesses product databases and provides personalized recommendations. Anthropic's case study also lists purchase assistance as a capability: Zapia can guide users through the purchase process, answering questions and facilitating transactions directly in messaging apps.